**Q: Do Claude Console and Claude Enterprise have two separate admin APIs with different base URLs? I assumed so, since they're different products.**

There is only one Admin API, and its endpoints all live under `https://api.anthropic.com/v1/organizations/`. Two things differ between the organization types. First, a Claude Console (Claude Platform) organization and a Claude Enterprise (claude.ai) organization authenticate with different Admin API keys. Second, each type can reach its own subset of the endpoints.

The subsets overlap partly. Members and invites work for both, groups are exclusive to Claude Enterprise, and workspaces are exclusive to Claude Console. If you maintain tooling for both kinds of organization, keep the base path the same, supply the right key for each, and check that the endpoint you want is offered to that organization type.